**Sending and organizing mail in an action**

To send a message from a one-click action in Anthropic's Email Agent Demo, the handler supplies a recipient, subject and body, and may add three optional fields:

```typescript
await context.sendEmail({
  to: "recipient@example.com",
  subject: "Email subject",
  body: "Email body content",
  cc: "cc@example.com",           // Optional
  bcc: "bcc@example.com",          // Optional
  replyTo: "reply@example.com"     // Optional
});
```

To change an existing message, it calls `archiveEmail`, `starEmail` or `unstarEmail`, `markAsRead` or `markAsUnread`, and `addLabel` or `removeLabel`. These methods, along with `sendEmail`, are provided by the `ActionContext` object that the handler receives as `context`.